Type patterns written for a live Claude Managed Agents stream (beta) also fit past events, so a C# client needs no second set of classes to inspect what happened earlier in a session. Cases for `BetaManagedAgentsAgentCustomToolUseEvent`, `BetaManagedAgentsSessionStatusIdleEvent` or `BetaManagedAgentsSessionStatusTerminatedEvent` apply to both. The reason is that items from the following call expose the same `.Value` types as streamed events:

```csharp
var history = (await client.Beta.Sessions.Events.List(session.ID)).Paginate();
```

Reconnect code relies on this when it looks for the newest status event and for calls that are still waiting.